Generating a new Canva design directly from Claude is one of the abilities that a Claude marketplace listing describes, next to browsing, summarizing and autofilling. The tool for it is named generate-design, and a second tool on the same list is named get-design-generation-job. Both are included in the Canva connector on claude.com.